A Go developer reading a Python example of Claude Platform workspace administration needs to capitalize the path and write `client.Organization.Workspaces`, which is also the C# form. A Rust or Java developer adds parentheses to get `client.organization().workspaces()`. In PHP the dots become arrows: `$client->organization->workspaces`. These are language-specific spellings of one Admin API namespace in the Anthropic SDKs, the one Python writes as `client.organization.workspaces`.